**Decision guide: getting a secret to a Claude Managed Agents agent**

An agent often needs to call a service that requires a key. These questions pick the mechanism.

**Does the client read its key from an environment variable and send it in a header or the request body?** Use an `environment_variable` credential in a vault, the credential store Anthropic manages for you. The sandbox (the container running the agent's code) holds only an opaque placeholder. The true value is swapped in as the request leaves, and only for the credential's allowed hosts.

**Is the secret part of the URL path?** A vault cannot handle it. Substitution applies to headers and body and never to the path. Slack incoming-webhook URLs are the typical case. Switch to header-based authentication, which for Slack means calling `chat.postMessage` with a bot token in `Authorization`.

**Is the environment a self-hosted sandbox?** The `environment_variable` credential type is not yet supported there, so register a custom tool.

**Do vault credentials fail to fit for some other reason?** A custom tool is again the answer. A custom tool is one that your application runs. The agent emits `agent.custom_tool_use`; when that call is allowed, your orchestrator, which already has the credential, performs it and replies with `user.custom_tool_result` on the same authenticated event stream. You expose no public endpoint, and the sandbox never sees the secret.

**Is it tempting to paste the key into the prompt?** Do not. An API key written in the system prompt or in a user message persists in the session's event history.